**Showing a product's site before Claude's approval page**

Some developers want new users to see their own site first when those users sign up through a remote, Verified MCP connector with a Claude account, which is a beta feature. The authorization server can do this by presenting a page of its own in place of an immediate redirect to Claude's approval page. Its contents are the product's name and a single Claude button. This is the optional page for requests with `idp_hint=claude`, the parameter Claude adds when someone picks Claude sign-in.